**Claude Agent SDK: which outbound hosts need to be open?**

*Locked-down container, no egress by default. What do I allow?*

The Claude Agent SDK needs outbound HTTPS to `api.anthropic.com`. If you run on Amazon Bedrock or Google Cloud's Agent Platform, allow HTTPS to that provider's regional endpoint instead.

Model traffic may be only part of your list. Agents that connect to MCP (Model Context Protocol) servers or call external tools have to reach those endpoints too, so go through each agent's servers and tools and allow outbound access for each one. The requirements are the same whether you use the TypeScript or the Python SDK.